**What happens when a self-hosted Managed Agents worker shuts down**

In Claude Managed Agents (beta, header `managed-agents-2026-04-01`), a self-hosted worker is the process on your infrastructure that claims work items and runs a session's tool calls. It can end in two ways: cancellation or a kill.

A canceled worker closes down the session it is running before the process exits. The procedure matches what the worker does when you ask it to stop one session through the work stop endpoint. A killed process skips all of this and performs no teardown.

The difference is most visible when the session has memory stores attached. During a canceled worker's teardown, new and changed files are still uploaded to the store, and the local store directories are removed. Deletions are the exception: the worker sends none at this point. If the agent deleted a memory, that memory remains in the store, unless a previous sync had already removed it there.

After a kill that precedes teardown, every memory edit that had not synced is gone. The store's directory under `/mnt/memory/` also stays behind. On a long-lived host, delete it before another session attaches the same store. A sandbox that handles a single session and is then thrown away requires no such cleanup.

Whether a signal turns into a cancellation depends on the worker type. The `ant` CLI worker reacts to SIGTERM and SIGINT without any configuration: it cancels a tool call that is in flight, posts that call's error result, and sets the work item to `stopped`. SDK workers need you to connect the cancellation yourself.